**Q: What's my signal that it's safe to move ZDR-eligible customers' Claude traffic onto a cloud platform?**

Wait for your Anthropic account team to confirm that zero data retention (ZDR) is on there. Until they do, don't rely on ZDR on that platform and don't move eligible traffic to it.

The conversation with them starts earlier than that. On any cloud platform, contact the account team before you accept the Platform Zero Data Retention terms, because they might need to set up access first. If the platform is Amazon Bedrock, allow for one more possible step: you might have to opt in at AWS after you accept the terms.